Inline Bash is shell code included in a Claude Code slash command, which is a command invoked by typing `/` followed by its name. Its role is to pre-compute information that the command needs. The output of `git status` is a typical example: the slash command gathers the repository's state through Bash, and no extra model calls are spent on fetching it.